**Claude Tag error: "That address is already connected as a gateway"**

The message "That address is already connected as a gateway. Enter your authorization server's own addresses, or remove the gateway first." appears while an admin connects an authorization server on Claude Tag's **Federated agent access** page. It means that either the token endpoint or the **Issuer URL** value is the address of a gateway connected in one of the organization's bundles. The admin can enter the server's own addresses instead, or delete that gateway's connection from its bundle before trying again.